A game studio's playtest-feedback bot is known to alter its tool list in the middle of conversations with the Claude Messages API. What the developer lacks is a sense of scale: does this hurt every chat or a handful, and how early?

Preserved thinking keeps a `thinking` block valid only while the `system` prompt, `tools`, and messages ahead of it are untouched. The Measure step of `/claude-api preserved-thinking-migration`, from the `claude-api` skill in Claude Code, puts numbers on the loss. It takes the multi-turn sessions captured from the developer's own integration and replays them with `"drop_block"`. The result names the conversations that lose `thinking` blocks, the turn where each loss occurs, and the reason.

Replays are real requests billed at the model's normal rates, so the skill states the cost and waits for approval.